`initial_events`, the events sent along with a session create request, decides which status a Claude Managed Agents session has at birth. With one or more events, the session is created directly in `running` and the agent loop starts in the same call. With the field omitted or set to an empty list, the session is registered in `idle`, no work starts, and the sandbox is provisioned only when the session first needs it.